**Deciding which Slack skills to remove**

Deciding whether to keep a skill attached in a Slack channel involves comparing how much Claude uses it with what the organization spends. Anthropic says organizations can now make that comparison in Claude Tag analytics, where "use and spend now sit side by side," and can remove the skills that are not earning their place. The feature behind this claim is the beta Skills view, announced in Anthropic's changelog on October 26, 2026.